Archiving a vault in Claude Managed Agents (beta) affects sessions differently depending on when they start. A vault is a per-user collection of credentials, and a session references it through `vault_ids` at creation. Once `POST /v1/vaults/{id}/archive` has been called, future sessions that reference that vault fail. Sessions that are already running continue.